**Model and feature compatibility of Claude prompt caching**

Prompt caching is supported on all active Claude models, and it can be used together with other API features, including tool use and vision. Two changes tied to those features break the cache. One is changing whether the prompt contains images. The other is modifying tool use settings. Requests meant to reuse a cached prefix need to keep both consistent with the request that wrote it.